A podcast network's producer reports something odd to the developer: she changed Claude's instructions from Slack in a group direct message with two editors, yet the same edit in the show's channel was rejected.

Both results match Claude Tag read-only mode. While the mode is on, manual changes to `instructions` or `model` are refused, with a single exception: a change made in Slack on a group direct message. Both halves of the exception matter. Editing that same group direct message's `instructions` from claude.ai is refused, and so is editing a channel, a workspace, or the Slack defaults. An organization owner gets the same refusal. The developer can tell producers that group chats stay adjustable from Slack and that channels don't. The mode belongs to the Claude Tag API, a beta open only to Claude Enterprise organizations.